# How to prepare test prompts for a Claude eval in Python

This guide covers the first three steps of the prompt evaluation (eval) workflow from the Claude Academy course on Claude with Amazon Bedrock: writing a baseline prompt, building a dataset, and collecting Claude's responses.

**Write the baseline template.** Start with a basic prompt that contains a placeholder for its input. The example below has a single input, the user's question.

**Build the evaluation dataset.** An evaluation dataset is a collection of sample inputs to be merged into the template. Because this prompt takes only a question, the dataset is a set of different questions. You can assemble the records by hand or have Claude generate them. Three records are enough to learn the process, although real-world evaluations might hold tens, hundreds or even thousands.

**Merge each record with the template.** Every record becomes one complete prompt:

```python
dataset = [
    "What's 2+2?",
    "How do I make oatmeal?",
    "How far away is the Moon?",
]

complete_prompts = []
for question in dataset:
    prompt = f"""
Please answer the user's question:

{question}
"""
    complete_prompts.append(prompt)
```

After the loop, `complete_prompts` holds three prompts, one per question.

**Send each prompt to Claude and collect the responses.** Repeat this for every record in the dataset. In the course example, the replies are "2 + 2 = 4", instructions for making oatmeal, and information about the distance to the Moon.

Keep each response paired with the question that produced it, since the next step of the workflow passes those question-answer pairs to a grader for scoring.